A free tier and a setup time measured in minutes are the two things promised to anyone who deploys managed databases, streaming or apps with one of the plugins in the Claude marketplace on claude.com. The plugin in question is Aiven, which covers services such as PostgreSQL and Kafka. These promises about cost and speed come from the Aiven plugin's marketplace listing.